Who created a smart contract, in which transaction, and what its verified source code and ABI (application binary interface) contain are questions Claude can answer on EVM chains. The creator and creation transaction come from `get_contract_creation`, while the code and the ABI come from `get_contract_source` and `get_contract_abi`. These three tools are part of the Etherscan connector listed in the Claude marketplace.